**Q: I heard Deloitte thinks the bigger risk with agentic AI is people rather than the technical rollout. True?**

That is Deloitte's position in Anthropic's 2026 State of AI Agents report. Deloitte said technical deployment is only half the challenge and that the deeper risk is failing to sustain behavior change after workflows are transformed. It forecast that organizations will pivot from exploring agentic AI to scaling it in 2026, and that they will do so by redesigning workflows and entire business units. Deloitte described a hybrid human-machine workforce as coming into focus, and its outlook carried the heading "Workforce transformation will determine who wins".